**Turning on data dashboards for a whole organization**

Deciding whether members of a Team or Enterprise organization can build dashboards and data stories with Claude Data falls to its Owners and Primary Owners. Team organizations start with the feature enabled, while Enterprise organizations get it by default from November 20, 2026 if no owner has saved a setting before then. An owner who wants to manage it goes to claude.ai/admin-settings/artifacts, which is Organization settings > Artifacts, and looks under **Templates**.